The `anthropic-version` header belongs on every Compliance API request, and every endpoint lives under `/v1/compliance/*`. Those two things are constant. The base URL and the way a request authenticates vary by organization. An organization with a Compliance Access Key or an Admin API key sends requests to `https://api.anthropic.com` and places the key in `x-api-key`, as in this Activity Feed call:

```bash
curl --fail-with-body -sS \
  "https://api.anthropic.com/v1/compliance/activities?limit=1" \
  -H "x-api-key: $ANTHROPIC_COMPLIANCE_ACCESS_KEY" \
  -H "anthropic-version: 2026-10-21"
```